**Q: Options for `quickdesign init`?**

The bootstrap command of the QuickDesign CLI (@quickdesign/cli) normally runs three steps: a doctor check for `ffmpeg`, a Claude Code skill install and a login. Six flags adjust that. `--skill-only` installs just the skill, while `--no-skill` does only the doctor check and login. `--no-auth` is meant for CI or scripted setups, and `--no-doctor` skips the ffmpeg check. `--force` overwrites existing skill files, and `--skill-dir` followed by a path sets a custom target for the skill.

```bash
quickdesign init --skill-only
quickdesign init --no-skill
quickdesign init --no-auth
quickdesign init --no-doctor
quickdesign init --force
quickdesign init --skill-dir ~/my/skills/quickdesign
```

With no flags at all, `quickdesign init` runs the full bootstrap.